**Postmortem: a Claude Sonnet 5.5 cost estimate that did not match the bill**

*What happened.* An analyst estimated monthly Claude API spend for a Claude Sonnet 5.5 agent in two ways. One sheet multiplied our token counts by rates. The other copied cost figures from Anthropic's guide "Optimizing for cost and intelligence." The two disagreed with each other and with our bill.

*Cause 1: a stale rate.* The first sheet priced cache reads, meaning prompt tokens served from the prompt cache, at $0.20 USD per million tokens. That was Claude Sonnet 5.5's launch price. The current price is $0.10 USD. On 900 million cache-read tokens, the sheet showed $180 where $90 was correct.

*Cause 2: computed figures read as invoices.* The second sheet drew on a chart labeled "notional USD." On such a chart, each request's token counts are priced at the stated rates, and no invoice is being reported.

*Cause 3: conditions dropped.* The copied numbers came from Anthropic's runs of September 24, 2026. Those runs used a pre-release build of Claude Sonnet 5.5, and a fallback model answered none of the attempts. Anthropic applied $2 USD per million input tokens, $10 USD per million output tokens and the $0.10 USD cache-read rate to the token counts each run recorded.

*Actions.*

- Correct the Claude Sonnet 5.5 cache-read rate, and leave other models' rows alone, because that price differs by model.
- Record a date beside every borrowed figure. Unless noted, the guide's costs are in USD at the list prices in effect when the benchmark ran.
- Mark borrowed figures as Anthropic-internal benchmark runs, which they are unless a reference says otherwise.